When Claude asks a database migration assistant for three shell commands in one reply, the developer's code joins the three outputs into a single string and sends that back. A colleague suggests sending three separate messages instead.

Neither matches how the Claude API's bash tool (`bash_20250124`) works. Every `tool_use` block, which is Claude's request for a command, gets exactly one `tool_result`, linked through `tool_use_id`. All of those results travel together in the next `user` message. In the Python SDK, where `bash_session` is the application's shell wrapper (restart handling omitted):

```python
tool_results = []
for content in response.content:
    if content.type == "tool_use" and content.name == "bash":
        result = bash_session.execute_command(content.input.get("command"))
        tool_results.append(
            {"type": "tool_result", "tool_use_id": content.id, "content": result}
        )
```

The commands run in order in the same session, and `tool_results` becomes the content of one `user` message.